**Smart Embed v3**

Smart Embed v3 is the version of Smart Embed that the docs present as the forward path, according to the Contact Center versioning reference of the partner-built Zoom plugin in Anthropic's knowledge-work-plugins GitHub repository. The reference attaches a condition to this: if an account still has older embed behavior, the integration should maintain version-gated code, that is, code whose path depends on which version is in use.